An unfamiliar range has appeared among the networks trusted by an event-photography platform's Claude organization, and nobody in the team chat remembers adding it. The team lets admins reach that settings page from anywhere, so a hijacked session is one possible explanation.

The list in question is the IP allowlist, a beta feature, and its changes can be audited. If the organization has set up the Compliance API, that API's Activity Feed records changes to the allowlist, and the team can review them there instead of relying on memory.

The record matters most with **Allow admins to access this settings page from any IP address** selected in the Claude Console (**Allow owners to access this settings page from any IP address** in claude.ai). That checkbox prevents lockout, but it also means an attacker who compromises an admin's or owner's session could update the list remotely.